A finance analyst, Rosa, wants to sort her company's cloud-run Claude sessions by the labels that teams put on them. Her script files every session with no labels under "unlabelled", and one team insists that its sessions are labelled.

The labels arrive in the `tags` field of the Compliance API's List remote sessions response (`GET /v1/compliance/apps/sessions/remote`), which covers Cowork sessions in Anthropic-managed cloud environments. `tags` is a map of the tags set on the session itself, with each tag key's text mapped to its value's text.

An empty map has several possible causes. The session may have no tags. It is also empty while the session is in a project, or when its tags aren't served. It can be empty as well for a session stored under a customer-managed key, or if the organization's data is kept for a limited time. Rosa's bucket is more accurately named "no tags returned".